A student contributor named Mateo has just had his plugin listed in a marketplace that locks each outside plugin to one commit. He pushes a fix and asks the maintainers how their nightly job decides that his listing is out of date.

Their job runs `bump-plugin-shas`, a GitHub Action from the anthropics/claude-plugins-community repository. For each external entry in `marketplace.json`, it resolves the upstream tracking target, the commit that the entry should follow, and compares it against the entry's pinned `sha`. By default the target comes from this command:

```
git ls-remote <url> HEAD
```

If an entry is flagged `releases-only` in the JSON file named by the `tracking-config` input, the target is instead the commit of the latest published GitHub release. Mateo's entry isn't flagged, so his pushed fix at `HEAD` makes the pin stale.